# The Message Batches API on Claude Platform

The Message Batches API is the batch processing feature of Claude Platform. It accepts many Messages API requests submitted together and works through them asynchronously, meaning that the answers are collected later and do not come back as immediate responses. All usage sent this way is charged at 50 percent of the standard API prices. Batching also increases throughput for large volumes of requests.